**Q: How many PD-L1 structures should I give Claude for a first Binder Gauntlet run, and where would I find more?**

Four or five Protein Data Bank (PDB) entries are plenty for a first run, according to the sample README in Anthropic's life-sciences repository. More public PD-L1 entries do exist: further antibody complexes, small-molecule-induced dimers and the two-domain ectodomain. If you want Claude to see more of them, search the PDB by the UniProt accession for human PD-L1, Q9NZQ7. The fetch script already puts four PD-L1 entries in `target/`: 4ZQK, 5IUS, 5C3T and the optional 5X8L.